Stream event types in the Claude API label each event in a streamed response. The list has six names: `message_start`, `content_block_start`, `content_block_delta`, `content_block_stop`, `message_delta` and `message_stop`. Those beginning with `message_` concern the whole message, and those beginning with `content_block_` concern one block of content inside it. The Python SDK exposes the name as `event.type`, which this raw event loop prints:

```python
for event in client.messages.create(
    model="claude-opus-5-6",
    max_tokens=64000,
    messages=[{"role": "user", "content": "Name a planet"}],
    stream=True,
):
    print(event.type)
```